Enterprise engineering organizations that work with Anthropic's Applied AI team are taken along a path with a defined start and end. The start is their first use of Claude Code. The end is an AI-native process that runs in an environment belonging to the organization and stays under the organization's own controls. The Applied AI team describes this path in an Anthropic webinar, available on demand, titled "From Claude Code to an AI-native SDLC" (software development lifecycle).